**How far does a plugin name's uniqueness reach?**

Uniqueness of a Claude Enterprise plugin's name is scoped to the container that holds the plugin, which is called a marketplace. An organization has marketplaces of its own, and every member can also keep personal ones. To tell which sort a given plugin sits in, check `owner.type` in the Plugins API response: it reads `organization` for the organization's marketplaces and `user` for a member's personal marketplace. This Python SDK call lists only the former:

```python
client = anthropic.Anthropic()

plugins = client.organization.plugins.list(owner_type="organization", limit=20)
```